`/ip-legal:oss-review` is the open source license compliance skill in the ip-legal plugin of Anthropic's claude-for-legal GitHub repository. It checks a dependency list, a single library, or outbound code that a team plans to open-source. Its decision posture gives Claude a firm rule for uncertain cases: when a license cannot be confidently classified, Claude is to flag it as "needs review" and is not to call it permissive. An invocation looks like this:

```
/ip-legal:oss-review ~/code/my-project/package.json
```